Some of the feedback that pre-launch testers gave on Claude Opus 4.6 was not glowing, and Anthropic wrote on February 9, 2026 that this was the point. By the company's account, what customers honestly report as working or failing directly informs which version of a model gets released. Equal candor about problems and about successes is, Anthropic said, the only reason its early access process for new Claude models works.